A research assistant named Felix maintains scripts for a lab that receives thousands of instrument output files. He needs to process them in batches, notice when files change, and search them with his own patterns. He suspects this goes further than what Claude Code's built-in tools are meant for.

The claude-automation-recommender skill, in the claude-code-setup plugin of anthropics/claude-plugins-official, has an entry for this in its MCP reference. Filesystem MCP, a Model Context Protocol server, is listed as best for "enhanced file operations beyond built-in tools." The reference recommends it for complex file operations such as batch processing, for file watching to monitor changes, and for advanced search with custom patterns.

Felix can connect it in project config (`.mcp.json`), which makes it available only in that directory, or in global config (`~/.claude.json`), which makes it available across all projects.